**`client.beta.messages.tool_runner` without compaction**

`client.beta.messages.tool_runner` is the beta method in the Anthropic Python SDK that creates a runner for an agentic tool-use loop. The Claude Cookbook tutorial on automatic context compaction (November 24, 2025, SDK 0.74.1 or later) builds its no-compaction runner from four arguments: `model`, `max_tokens`, `tools` and `messages`. The `tools` value is a list of Python functions decorated with `@beta_tool`, which passes each function's arguments and docstring to Claude as tool metadata.

```python
import anthropic

client = anthropic.Anthropic()
MODEL = "claude-sonnet-4-6"

runner = client.beta.messages.tool_runner(
    model=MODEL,
    max_tokens=4096,
    tools=tools,
    messages=messages,
)
```

Because `compaction_control` is absent, the conversation history is not summarized.